**`ElicitResult` (MCP schema 2026-07-28)**

`ElicitResult` is the result a Model Context Protocol (MCP) client returns for an `elicitation/create` request, in which the server asks the user for additional information. The `action` field is required. The `content` object is optional, and each of its values may be a string, a number, a boolean or an array of strings.

```ts
interface ElicitResult {
  action: "accept" | "decline" | "cancel";
  content?: { [key: string]: string | number | boolean | string[] };
}
```